**Which Java calls read events from a Claude Managed Agents session? I need both what already happened and what happens next.**

The Anthropic Java SDK has one call for each need, both under the beta namespace `client.beta().sessions().events()`. `streamStreaming` tails live events over server-sent events (SSE). `list(...).autoPager()` walks the events the session has already produced.

```java
// Live events over SSE
client.beta().sessions().events().streamStreaming(session.id());

// Past events
client.beta().sessions().events().list(session.id()).autoPager();
```

A client that reconnects partway through a session uses the two together. It opens the stream first, lists past events to collect their ids, and then tails live events while skipping any id it has seen. Open the stream in try-with-resources. Looping over the stream object directly with `for` needs Java SDK 3.3.0 or later.